An internal auditor needs a record of system activity from last month. He has filed a request with the engineering team and is waiting for someone to have time to dig out the right file. He wonders whether auditors anywhere get such records without the middle step.

At Capitec, one of South Africa's largest banks by client volume, they do. Anthropic's customer story on Capitec reports that auditors now query the bank's log systems through Claude themselves rather than waiting for an engineer to find the file. The auditor puts the query through Claude, and the engineer is no longer the go-between for locating it. Audits were among the demands that once crowded out product work at the bank. Group CIO Andrew Baker recalled, "Seventy percent of our time was audits, support, uptime, what happened to this."